The admin dashboard of a wedding-speech drafting service needs columns for what Claude wrote, why it stopped, and how many tokens each draft used. The developer was about to estimate token counts from word counts.

No estimate is needed, because each Messages API response carries these values:

```json
{
  "id": "msg_01XFDUDYJgAACzvnptvVoYEL",
  "type": "message",
  "role": "assistant",
  "content": [{"type": "text", "text": "Hello!"}],
  "model": "claude-opus-5-6",
  "stop_reason": "end_turn",
  "stop_sequence": null,
  "usage": {"input_tokens": 12, "output_tokens": 6}
}
```

The drafted words are in `content`, an array of blocks, and a text block keeps them in its `text` field. The reason for stopping is `stop_reason`, which is `"end_turn"` in this example, and `stop_sequence` is `null` here. Token counts are under `usage` as `input_tokens` and `output_tokens`. The `id` and `model` fields let the dashboard label each row with the message and the model behind it.